**Q: What keys can go inside `configs` on the browser toolset? I saw a `type` key in there and assumed it was a mistake.**

It's intentional: `type` is the name of one of the browser family's members, separate from the entry's top-level `type: "browser_toolset_20260801"`. In the beta Claude Messages API, `configs` is keyed by member name, and the accepted keys include `type`, `close_tab`, `double_click`, `file_upload`, `find`, `form_input`, `get_page_text`, `hold_key`, `hover`, `javascript_exec` and `key`. The list goes on with further members, such as `left_click` and `navigate`.

Each key holds that member's config overrides, and each is optional or may be null:

```json
{
  "type": "browser_toolset_20260801",
  "configs": {"type": null, "hover": null}
}
```